Brazil and Japan joined the United States, as of April 15, 2025, as places where Claude could look up information on the web. Paid plans in those regions had the capability switched on automatically, whereas an organization on Claude for Work needed its administrator to turn it on in settings. This capability was Claude's web search, which Anthropic had first released in the United States in March 2025.